Her old shell scripts attached an opt-in header to every request, so the developer of a stargazing-tour planner searches her new Terraform configuration for the place to put it. She is defining a Claude Managed Agents agent with `anthropic_beta_agent`.

Most of the time there is nothing to add. In the Anthropic Terraform provider, each resource type with `beta_` in its name, such as `anthropic_beta_agent` or `anthropic_beta_environment`, calls a beta API. The provider sends any beta header that every call to the API needs, so she doesn't configure those herself.

Manual work comes in only for an additional header, for example one that a single argument of the resource needs. She lists that header in the type's `betas` argument. Not every type has `betas`, so she checks the resource's reference page on the Terraform Registry, which gives its arguments and attributes.